**Protecting widget negotiation when a local server runs in Claude Desktop**

Widget-capability negotiation between Claude Desktop and an MCP app can be swallowed by the SSE probe unless the transport is forced to `http-only`. There is a second constraint: as of version 0.1.0 of the build-mcp-app skill, current Desktop builds still need `command` and `args` entries under `mcpServers`, with no native `"type": "http"` option. The skill, in Anthropic's mcp-server-dev plugin, meets both by launching `mcp-remote` through `npx`:

```json
"command": "npx",
"args": ["-y", "mcp-remote", "http://localhost:3000/mcp",
         "--allow-http", "--transport", "http-only"]
```